# `--use-stored-auth`

`--use-stored-auth` lets the MCP Inspector CLI reuse a login that a person completed in the web Inspector on the same machine. It reads the stored auth for `--server-url` and injects it as `Authorization: Bearer`. When a refresh token is stored, the CLI runs the refresh grant first, injects the fresh token and persists the rotation. If nothing matches, it exits with code `3` (`no_stored_token`) and lists the stored server URLs.

```bash
mcp-inspector --cli --transport http --server-url https://api.example/mcp \
  --use-stored-auth --method tools/list
```